After a test run of an agent that searches the web and runs code in a sandbox, a developer wants to know what each Claude API call consumed. Part of the cost comes from usage-based charges, since web search and code execution are server tools (run by Anthropic) that add charges at their own rates on top of tokens. The token part is visible in every response, tool use or not: input and output counts both appear in the `usage` metrics.